A shipping insurer's platform team runs Claude Enterprise and has been testing its prompt-screening rules by replaying a folder of made-up prompts overnight. The samples look nothing like what adjusters really type.

Shadow mode in Inference hooks replaces that replay. Inference hooks send prompts, tool calls and, optionally, files to the organization's AI security server for an allow or deny verdict. In shadow mode, the server receives everything the organization chose to check and answers exactly as it would when enforcing, so the team can tune its policy on live traffic first. A deny blocks nothing, and a request proceeds to the model even if the server can't be reached.

One exception applies: with **Check files** (beta) on, a few files are still refused. The team enables it by setting **Mode** to **Shadow mode** and turning on **Enforce verdicts**.